**I switched my tools from raising `RuntimeError` to raising `ToolError`, and now those failures have vanished from my logs. Is this a bug in the Anthropic Python SDK?**

No, the SDK is designed that way. `ToolError`, from `anthropic.lib.tools`, represents an intentional error response: your tool is deliberately telling the model that something went wrong, so the SDK sends the error to the model and writes no log entry for it. A plain exception such as your earlier `RuntimeError` gets different handling. The SDK logs it and also sends its `repr()` to the model as a text error.

The model hears about the failure in both cases, and only the logging and the error's form differ. If you want a record of the failures you report with `ToolError`, log them in your own tool code before raising.